**Am I right that the controller-or-processor question in the privacy-legal setup changes how DPAs get reviewed?**

Yes. The cold-start interview of the privacy-legal plugin, in Anthropic's claude-for-legal repository, asks whether your company is mostly a controller, mostly a processor, or both. In its terms, a controller handles its own users' data for its own purposes, while a processor handles customers' data for the customers' purposes.

Your answer feeds `/dpa-review`, the plugin's skill for reviewing DPAs (data processing agreements). That skill auto-detects which side of a given DPA you are on and applies the matching half of your playbook.